Overwriting a header that the client sets, or sending two values under a name already set on the builder, are both possible outcomes when extra parameters are added to a Claude API request in the Anthropic Java SDK. That is why the mechanism should be fed trusted input data and nothing else, for security reasons. It consists of three builder methods on params classes like `MessageCreateParams`, one for each place an undocumented parameter can go:

```java
builder
    .putAdditionalHeader("Secret-Header", "42")
    .putAdditionalQueryParam("secret_query_param", "42")
    .putAdditionalBodyProperty("secretProperty", JsonValue.from("42"));
```

In this snippet, `builder` is the result of `MessageCreateParams.builder()`.